**Pilot checklist for a first round of Managed Agents dreams**

Use this list before enabling dreams, the research preview feature of Claude Managed Agents that turns a memory store and past session transcripts into a new, curated memory store.

1. **Keep the first batch small.** A dream accepts 1 to 100 sessions, and each additional or longer session adds to the cost. Begin with a handful, judge the curation quality of the output store, and increase the batch only when the result is satisfactory.

2. **Check the header on memory store calls.** Reviewing, archiving or deleting the output store happens through the Memory Stores API, whose beta header is `agent-memory-2026-07-22`. That value is separate from `dreaming-2026-04-21`, used by dream endpoints, and from `managed-agents-2026-04-01`, used by session calls. The SDK sets it on each call, while a hand-written HTTP client has to send it itself.

3. **Plan creation volume around the default rate limits.** Those limits govern dream creation throughout the research preview. A pilot that needs more headroom asks for it by contacting support at https://support.claude.com.

4. **Decide who deletes transcripts, and when.** A Managed Agents session is a stateful resource, and its transcript stays until the developer deletes it. The session that runs the dream pipeline is archived, not deleted, when the dream ends, so its transcript remains available too. Dreams are not eligible for zero data retention (ZDR), apart from self-hosted Managed Agents under Legacy ZDR.

5. **Schedule deletions after the dream finishes.** Deleting an input session while a dream is in progress makes it fail with `input_session_unavailable`.